Managed Agents accepts Files API uploads in two ways: as read-only session resources mounted in the sandbox under `/mnt/session/uploads`, or by `file_id` in an `image` or `document` block of a `user.message` event. This pairing is available for all models on three platforms, namely the Claude API, Claude Platform on AWS, and Claude Models on Google Cloud (Anthropic managed). Microsoft Foundry (hosted on Anthropic) is not one of them.